**Q: Plan is to launch our Enterprise Frontier Safeguards bucket in `us-west-2` for the pilot and migrate it to Frankfurt afterward. Any catch?**

The catch is that the migration isn't possible. With customer-owned storage for Enterprise Frontier Safeguards (EFS, in beta) on Amazon S3, you can't change a bucket's region later, so pick the region you want to keep before you create anything.

Both of your candidates are supported. The full list is `us-east-1` (the recommended one), `us-east-2`, `us-west-2`, `eu-central-1`, `eu-west-1`, `ap-northeast-1`, and `ap-southeast-2`. The setup file, which you get from the Claude Console, creates the bucket and its KMS key together: the key lives in the same AWS account and the same region as the bucket.